On her first day, new hire Ingrid cloned the team repository and started Claude Code. It asked her to approve some servers she didn't recognize, so she said no. A colleague later explained that they were MCP servers, tool providers the team defines in the project's checked-in `.mcp.json` file. Now she wants them, but restarting doesn't bring them back.

Her earlier rejection is the obstacle, so the file needs no editing. Claude Code has a command that resets project approvals:

```bash
claude mcp reset-project-choices
```

After running it, she restarts Claude Code to see the approval prompt again and approves the servers. She then runs `/mcp` in the session to check that they show as connected. The same command helps when the prompt was dismissed without an answer.